Checking the fields Claude sends, recomputing the arithmetic and filing the draft are the three server-side steps on a request made through the Taokeh connector. Reading the document itself is left to Claude. Taokeh, which offers accounting software for Malaysian small businesses, says in its Claude marketplace listing that "Taokeh's server never calls a language model on connector requests."